**Marketplace invariant I1**

I1 is the first of the marketplace invariants, numbered I1–I11, that `claude-plugins-official` layers on top of the schema check. These invariants also apply to the `claude-for-legal` repository. I1 says the `plugins[]` array should be alpha-sorted by name, ignoring case. In `claude-for-legal` it is currently a known warning, because the array follows a curated display order. A contributor who adds a plugin should ask before re-sorting the whole array.